Someone who obtains both tokens of an MCP tunnel in Claude Enterprise is able to pose as the tunnel stack's proxy. A forward proxy that intercepts TLS and inspects all connections is in a position to read both. One of them is the connect token. The other carries the power to add a certificate authority (CA) to the tunnel or to revoke one. That second credential is the setup token, and you should revoke it once setup is finished.